Amara, a cloud administrator, is writing the trust conditions that let a repository's security scans sign in to Amazon's cloud. Developers run scans on pull requests, every Monday on `main`, and sometimes by hand on a branch called `release`. She needs to know exactly which identities to list.

For the Claude Security Plugin's GitHub Action, Amazon Bedrock and Foundry match full subjects. A full subject is the repository's OIDC subject, printed by `gh api repos/OWNER/REPO/actions/oidc/customization/sub --jq .sub_claim_prefix`, followed by a suffix for the kind of run:

- `<subject>:pull_request` for pull request reviews
- `<subject>:ref:refs/heads/<branch>` for each branch of a scheduled or manual scan

Amara therefore lists three: `<subject>:pull_request`, `<subject>:ref:refs/heads/main` and `<subject>:ref:refs/heads/release`. Each further branch that someone scans on a schedule or by hand needs its own entry.